Applications that regenerate reminders such as a current timestamp or token count on each Claude Messages API call must not rewrite the older copies in history. A one-turn reminder that has expired adds no input tokens, yet it has to be resent exactly as first written, in its original place. Removing or altering it can bring a 400 error on models with preserved thinking. The rule covers turn-scoped system messages, set with `clear_at: "next_user_message"` under the `mid-conversation-system-clear-at-2026-08-21` beta header on select models.